**Timeline: from first question to owner sign-off**

The grant-rfp-writer skill in Anthropic's Small Business plugin gives Claude rules for each stage of a grant or RFP response. The stages below show where its guidance on correspondence, checking and approval applies.

**Before any writing.** Claude builds the compliance matrix, a table that ties every requirement in the solicitation to the part of the response that answers it and gives each row a status.

**Whenever the funder is addressed directly.** Question submissions, the cover letter and any correspondence with a program officer are written after reading the shared voice profile. The purpose is to have them sound like the organization and not like a proposal shop.

**During drafting.** A missing number, reference or credential gets a gap marker, such as one beginning `[NEEDS RAY]`, that names who can answer and what is needed.

**Before anything is sent.** A seven-point check is run. The matrix rows must all be complete, page and format limits respected, and all forms present and signed. No placeholder or gap marker may be left. The portal registration must be active with credentials tested, the deadline confirmed, and file names and formats matched to what was specified.

**After the check.** Passing the seven points does not release the submission. The owner must approve it explicitly, having seen its contents, its recipient and its due date, along with the commitments it creates for the organization: the certifications, the obligation to deliver, and the reporting that a win brings.